To tie Claude Code's OpenTelemetry metrics and events to a repository, Claude Code can label them with `vcs.*` repository attributes. For commit events, the `vcs.ref.head.*` attributes come with `OTEL_LOG_TOOL_DETAILS`. The option that adds the repository tagging first shipped in version 2.1.269 of Claude Code, and its name is `OTEL_METRICS_INCLUDE_REPOSITORY`.